Matched observation age and explicitly scoped outcomes are the two means by which one Agent Skill makes a fair comparison among the formats and themes of organic Facebook Page posts. In the Claude marketplace, the Facebook Posts Skills - Automations.app plugin offers this comparison under the name facebook-post-format-performance-review. The review extends to organic Page posts and no further, so Ads, Reels and publishing are excluded.